**Some sessions of our paused agent are already archived, and a couple were terminated. Can I count on their files staying around until the investigation is over?**

You can't. On a self-hosted Claude Managed Agents server, pausing an agent gives no protection to the `/workspace` volumes of sessions that are terminated, archived, or deleted. Those sessions can lose their volumes at any time, whether or not the agent is paused.

If a volume still exists and holds something you need, mount it read-only and copy the files now with a tool that doesn't follow symbolic links, such as `tar`. For sessions you haven't archived yet, copy first and archive second. Archiving can't be undone, and the session can lose `/workspace` at the stack's next check, which can come at once.